A general contractor in Ohio is renovating a small restaurant. The kitchen walls need tile, the dining room needs a vinyl floor, and he has to know what both will cost before he commits to a number. He would like to handle the search and the pricing in Claude.

Flume is a plugin listed in the Claude marketplace on claude.com for this kind of job. It finds and prices ceramic and porcelain floor and wall tile and vinyl flooring. Its scope is projects in the US, so an Ohio restaurant qualifies, and both of his materials are covered: ceramic or porcelain for the walls, vinyl for the floor. To get it, he opens the Flume listing at claude.com/marketplace/plugins/flume and selects "Add to Claude", which opens in a new tab.